After months of discussion, Elena's working group has agreed to back her change to the Model Context Protocol (MCP), and the write-up and prototype are done. She worries that she must now petition the project's senior reviewers herself, and she still cannot open pull requests on the specification repository. The last step for a Specification Enhancement Proposal (SEP), the route for protocol changes, addresses both concerns. It follows the SEP workflow, and the SEP's sponsor, here her working group, brings it to the Core Maintainers for review. By this point an author should be a member of the working group and have access to open pull requests on the specification repository, as described under the Member role. Because Elena lacks that access for now, the working group's leads open the pull request.